**`BUDGET_USD` in the knowledge-wiki notebook**

`BUDGET_USD` is the spending limit in the notebook of the knowledge-wiki quickstart (anthropics/claude-quickstarts), and it is applied twice. Before the build, the cell that creates the agents prints a list-price estimate for the chosen corpus, whichever tier (document set) that is, and the notebook stops if the estimate is over `BUDGET_USD`. The Claude Managed Agents build session then carries the same budget as a cap. At that cap the platform stops new work, to within one model request per working agent.